When a pitch deck template names something one way and the underlying data names it another, the finished slide should carry the template's wording. That choice comes only after both terms have been identified and confirmed to mean the same concept, and a footnote is added afterward if the wording needs clarifying. These four steps (identify, confirm, use the template term, footnote if needed) appear under the heading "Template Uses Different Terminology" in the Content Mapping Reference, a file in the Pitch Agent plugin's pitch-deck skill in the GitHub repository anthropics/financial-services.